When handing out administrative access in Claude Enterprise, an organization should match each admin to the least-powerful role that still lets them do their work. One role should be left out of everyday administration altogether. It carries certain actions that are unavailable to an Owner, an Admin, or any other role, so it warrants special attention. That role is the Primary Owner.